**Q: Does Artemis think you can just add AI to an existing security stack?**

Its CTO says no. Dan Shiebler, co-founder and CTO of Artemis, a cybersecurity startup building an AI-native protection platform on Claude, put it this way in Anthropic's case study: "You can't bolt intelligence onto a fundamentally static architecture. You have to start over, with AI as the reasoning engine, not an add-on." The remark follows the case study's account of traditional security stacks, which are built on static rule sets and manual investigation workflows. Artemis itself uses Claude as the core reasoning behind its security agents.